`argocd.argoproj.io/hook-finalizer` is the finalizer to remove, for example with `kubectl edit`, when an object stays on Argo CD during cleanup of a Claude Enterprise MCP tunnel. That cleanup applies to installs following the Helm removal instructions where a failed setup Job or its pods remain. This command removes the Job and its objects:

```bash
kubectl delete job,sa,role,rolebinding,netpol -n mcp-tunnel \
  --field-selector metadata.name=mcp-tunnel-setup
```